Three beta header values, `mcp-client-2025-11-20`, `mcp-client-2026-09-15` and `mcp-client-2026-11-21`, act as version selectors for a Claude API server tool whose type string is undated. That tool is the MCP connector, declared in `tools` with the type `mcp_toolset`. To use it, put one of these values in the `anthropic-beta` header, picking one that the platform you call accepts.